Long reply chains are Arjun's daily problem. He coordinates volunteers for a festival, and he draws arrows on paper to work out who answered whom. He already tinkers with the Claude Agent SDK email agent demo and wants it to map those conversations.

The Email Thread Visualizer use case in the demo's UI State and Components Specification describes such a map. The specification is an undated TypeScript proposal whose checklist is unchecked. The persistent state is declared in `thread-visualizer.ts`:

```typescript
export const config: UIStateTemplate<ThreadVisualizerState> = {
  id: "thread_visualizer",
  name: "Email Thread Visualizer",
  description: "Visualizes email thread relationships",
  initialState: { threads: [] }
};
```

The listener `thread-builder-listener.ts` builds the thread relationships. Two components display them: `thread-graph.tsx`, a D3 graph visualization, and `participant-network.tsx`, a network of participants. When a conversation is finished or noisy, Arjun would use the action `archive-thread.ts` to archive the entire thread or `mute-thread.ts` to mute it.